To keep context current, a Python stock-room helper for a bike shop on Claude Fable 5.1 overwrites `messages[0]` before each call with the session date and shop instructions. The `prefix_diff.py` comparison script prints:

```
messages[0] (user) content[j] changed at char N
```

The Claude API calls this preserved-thinking break `first_message_rewritten`, kind `blocks_modified` or `blocks_removed`, often with `system` in `sections`. Replayed `thinking` blocks verify only when earlier conversation is unchanged. Reassigning `messages[0]` after creation causes it, as does a context header rendered per request. Moving text out of a running conversation's opening message is the same break.

The helper should announce context once, freeze it, and append a message describing each later delta. One exception applies: a file or stored memory the user wouldn't expect Claude to trust goes only in a `tool_result` block, the first version included.